Up to 500 groups come back from a List Compliance Groups call on the Claude API (`GET /v1/compliance/groups`) unless the request asks for a different cap. That cap can go as low as 1 and as high as 1000, so a client that wants the largest possible batch per request asks for 1000. The optional numeric query parameter that sets it is `limit`.